**Our Ruby server handles lots of separate customer chats with Claude, using the SDK's refusal fallback middleware. I was going to stash a single fallback state in a constant and share it everywhere. Fine?**

No, `Anthropic::BetaFallbackState` is scoped to one conversation. It is the state object that accompanies `Anthropic::BetaRefusalFallbackMiddleware`, the beta mechanism by which the Anthropic Ruby SDK retries refused requests on providers without server-side fallback support. Create a new one when a chat begins, keep it with that chat, and hand the same object to each of that chat's `client.beta.messages` calls:

```ruby
states = Hash.new { |h, chat_id| h[chat_id] = Anthropic::BetaFallbackState.new }

client.beta.messages.create(
  model: model_id,
  max_tokens: 16000,
  messages: history,
  request_options: {fallback_state: states[chat_id]}
)
```

Two customers get two state objects, while ten turns of one chat share a single object.